# How to make Claude Code artifacts less automatic

Claude Code does several things on its own around an artifact it publishes: it opens the browser, watches for comments, answers comments sent to Claude, and can make small changes to the artifact's local file during publishing. Each behavior has a separate environment variable, and `0` switches it off.

**Keep the browser closed.** Set `CLAUDE_CODE_ARTIFACT_AUTO_OPEN` to `0`, and publishing a new artifact no longer opens the browser automatically.

**Stop unprompted replies.** On Claude Code v2.1.228 or later, `CLAUDE_CODE_ARTIFACT_COMMENTS_AUTOREACT=0` stops Claude from replying on its own to comments sent to it.

**Drop comment handling.** `CLAUDE_CODE_ARTIFACT_COMMENTS=0` reaches further. Claude Code stops watching an artifact for comments, and the `Artifact` tool can no longer read them or reply to them. This variable needs v2.1.221 or later. If `CLAUDE_CODE_DISABLE_NONESSENTIAL_TRAFFIC` has already turned artifacts off, setting it has no effect.

**Leave the local file alone at publish time.** On v2.1.300 or later, `CLAUDE_CODE_ARTIFACT_PUBLISH_EDITS=0` stops Claude from applying small changes to the artifact's local file as part of publishing it.

To apply these choices every time `claude` runs, put them under the `env` key of `~/.claude/settings.json`. This example turns off the browser launch, the automatic replies and the publish-time edits, and leaves `CLAUDE_CODE_ARTIFACT_COMMENTS` unset:

```json
{
  "env": {
    "CLAUDE_CODE_ARTIFACT_AUTO_OPEN": "0",
    "CLAUDE_CODE_ARTIFACT_COMMENTS_AUTOREACT": "0",
    "CLAUDE_CODE_ARTIFACT_PUBLISH_EDITS": "0"
  }
}
```

For one terminal session on macOS, Linux or WSL, export the variable before launching:

```bash
export CLAUDE_CODE_ARTIFACT_COMMENTS="0"
claude
```